**Q: I'm a paralegal who spends all day on document review for two cases. The litigation-legal setup lists several roles, and I assume I belong under the firm option even though I'm not a lawyer. Correct?**

Yes. In the `/cold-start-interview` skill from anthropics/claude-for-legal, the firm role covers the associate or paralegal who actually produces the work product, going deep on one or a few matters through brief drafting, discovery, deposition prep and document review.

The other two defined roles look different. In-house counsel own many matters at once, most of them run by outside firms, and status rollups and board memos are part of the job. Solo or small-firm lawyers intake, triage, advise and draft with no partner above them, and their economics are contingency or retainer.